Once the terms of a proposal are confirmed, they can serve as the basis for a draft contract, a client document, a renewal, a handoff or a change. In Automations.app's Proposal & eSign Proposals plugin for Claude, that step from confirmed terms to drafts is the job of one of its six components, named contracts-and-client-documents.